Tomás builds software for concert venues. His operators want a card showing how sales for an upcoming show are pacing, and none of the agent's standard cards does that.

He is working from the reference merchant agent in Anthropic's anthropics/commerce-agents repository, whose built-in components are `present_metrics`, `present_digest`, `present_change_preview` and `present_suggestions`. A vertical, meaning a version of the agent for a particular kind of business, adds its own components as extensions. The repository's examples add three this way: `present_occupancy_calendar`, `present_plan_mix` and `present_event_pacing`. Tomás can study `present_event_pacing` as a worked example and then add his own component as an extension. The commerce-ui-tools skill is the one that covers this topic.